Turning the code that Zoom returns at the callback into usable tokens takes one POST with three body fields and two headers. The body holds the grant type, the `code` and the `redirect_uri`, sent as `application/x-www-form-urlencoded`. The `Authorization` header is `Basic` followed by the base64 encoding of the client ID and client secret joined by a colon. The Zoom plugin's OAuth flows guide sends this request to `https://zoom.us/oauth/token` as the `authorization_code` exchange of User Authorization OAuth.

```javascript
qs.stringify({
  grant_type: 'authorization_code',
  code: code,
  redirect_uri: process.env.ZOOM_REDIRECT_URL
})

headers: {
  'Authorization': `Basic ${Buffer.from(
    `${process.env.ZOOM_CLIENT_ID}:${process.env.ZOOM_CLIENT_SECRET}`
  ).toString('base64')}`,
  'Content-Type': 'application/x-www-form-urlencoded'
}
```